A logistics route-planning assistant has carried the same reasoning switch in its config for a long time. Its developer now plans two changes at once: moving to a newer Claude model and priming the long depot-rules prompt at startup.

The switch is extended thinking, `thinking.type: "enabled"`, and it affects both plans on the Claude API. Only Claude Mythos Preview and Claude 4.6 and earlier models accept it, so the target model has to be checked against that list. The setting also cannot be combined with `max_tokens: 0`, the value that turns a request into a prompt cache pre-warm; the pair returns `invalid_request_error` even on a model that accepts extended thinking.

If the assistant's traffic moves to adaptive thinking, the pre-warm can match it by sending the same `thinking` and `effort` values. If it stays on extended thinking, the pre-warm has to leave `thinking.type: "enabled"` out.